**Q: Claude Code started a long shell job in the background and it got stopped after about half an hour. Is that a bug?**

It is intended. Claude Code 2.1.285 (September 29, 2026) changed background Bash and PowerShell commands so that they stop after a time limit. The limit is the command's `timeout` when it runs with `run_in_background`. The default is 30 minutes, which matches what you saw, and the maximum is 2 hours.

Claude is notified when a background command is stopped this way. For a job that needs more than 30 minutes, the command needs a longer `timeout` together with `run_in_background`, and that value can go no higher than 2 hours.